**Browser sign-in from the Sign in with Google Cloud button**

A user of Claude Desktop 19.28495.1 or later can authenticate to Claude Models on Google Cloud (Anthropic managed) by clicking **Sign in with Google Cloud** and then signing in through the browser. The resulting Google token is kept by Claude Desktop on the user's own device. Behind the flow is an OAuth client, which an administrator has to create in the organization's Google Cloud project. For Claude Desktop on 3P (third-party inference), this method is called in-app Google sign-in.